"The AI investment firm" is a guide from Anthropic about adopting AI in the investment business. Its intended readers are investment and trading firms, and it names nine kinds: hedge funds, systematic managers, market makers, digital-asset firms, private equity firms, private credit firms, venture capital firms, wealth managers, and financial advisors. The guide is listed as a 49-minute read.